Internet-enabled sandboxes (`egress.mode: publicInternet`) in self-hosted Claude Managed Agents on Kubernetes must reach your servers but stay away from the cluster's own addresses. Four ranges are blocked by the sandboxes chart itself: `10.0.0.0/8`, `172.16.0.0/12`, `192.168.0.0/16` and `100.64.0.0/10`. The cluster's API endpoint, plus every pod, service or node range beyond those four, goes under `egress.clusterCIDRs` in `cma-values.yaml`. Access to the server pods, which run in namespace `cma-server` with the label `anthropic.com/role: server` and port `8400`, comes from `egress.cmaServer`.